A brewery's batch-log agent was halted during a tank replacement, and the developer wants a script that keeps its old sessions' files from being cleaned up once work resumes.

On a self-hosted Claude Managed Agents server, an update session request with no changes resets a session's idle time, which can keep counting during a pause. With the Python SDK's beta sessions methods, one loop covers an agent's idle sessions:

```python
client = Anthropic()

for session in client.beta.sessions.list(
    agent_id="agent_local_011CYm1BLqPXpQRk5khsSXrs", statuses=["idle"]
):
    print(session.id, client.beta.sessions.update(session.id).updated_at)
```

`update` receives the session ID and nothing else, and the script prints the `updated_at` that each call returns. Substitute the real agent ID and point the terminal at your own server. Run the script as an administrator. Because this agent is paused, hold off until its status is `paused`, and run the loop just before unpausing.